# Worked Example: Seeing Bash and MCP Arguments in Claude Code Events

An administrator exports Claude Code events through OpenTelemetry (OTel) and wants to know which Bash commands and MCP tools sessions run. Claude Code doesn't log tool input arguments and parameters by default, so the administrator adds one variable to the existing export configuration:

```bash
export OTEL_LOG_TOOL_DETAILS=1
```

A developer then runs a custom command that leads to a long Bash command and a file search. The backend now receives the following.

1. The `user_prompt` event includes the verbatim `command_name`, as it does for custom, plugin and MCP commands.
2. The `tool_decision` and `tool_result` events include `tool_parameters`, which covers Bash commands, MCP server and tool names, and skill names. The long command appears whole, because fields such as `full_command` are untruncated.
3. The `tool_result` events also include `tool_input`, with file paths, URLs, search patterns and other arguments. Values over 512 characters are truncated, and the total is bounded to about 4 K characters.
4. The cost and token counters and the `api_request`, `api_error` and `api_refusal` events carry agent, skill, plugin, and MCP server and tool names that they otherwise hide.
5. In traces, the `claude_code.tool` span carries input-derived attributes such as `file_path`, plus `tool_input` under detailed beta tracing.

This data goes only to the configured OTel endpoint, never to Anthropic. Arguments may still hold sensitive values, so the backend should filter or redact them as needed.

Turning the flag off doesn't remove every detail. In sessions Claude Desktop owns, tool events still name its in-process servers and their tools. The mobile simulator action event still includes some arguments, such as a URL's host and path in `sdk_host.url` and an app's bundle identifier in `sdk_host.bundle_id`.